# Troubleshooting: the prompt cache is not reused between Claude Messages API calls

**Symptom.** An application makes consecutive calls to `POST /v1/messages` with what should be the same opening content, yet the cached prefix of the prompt is not reused.

**Check where the marker lands.** The Claude Messages API offers an optional `cache_control` parameter at the top level of the request body. When it is present, the API puts a cache_control marker on the last cacheable block of the request automatically, so the caller does not pick the block.

**Ask the server for the reason.** The optional `diagnostics` object has one field, `previous_message_id`, limited to 256 characters. Fill it with the `id` of the previous `/v1/messages` response that this client received, which begins with `msg_`. The server compares the prompt fingerprint of that earlier request with the current one. If the cache prefix could not be reused, the response includes `diagnostics.cache_miss_reason`, which explains the divergence.

The first turn has nothing to compare against, so opt in with `null`:

```json
{"diagnostics": {"previous_message_id": null}}
```

On later turns, send the full ID from the previous response in place of this placeholder:

```json
{"diagnostics": {"previous_message_id": "msg_..."}}
```

**Compare what was actually sent.** Read `cache_miss_reason`, then set the two request bodies side by side. Include the top-level `system` parameter in that comparison. It holds the system prompt, the context and instructions (such as a goal or role) given to Claude, and it may be written either as one string or as an array of text blocks.